Technology developers, and scientists learning a technique in depth, can keep their method constant and leave open both what they study and which question they ask. The payoff is freedom to search for the strongest applications and to compare results between systems, as with a researcher who builds a new microscopy method and then looks for its most impactful uses. Anthropic's bio-research plugin names this choice "Fix the Tool" in its Parameter Fixation Strategy reference.